**FFmpeg screenshots for visual quality**

FFmpeg gives a Claude video creation agent a way to look at its own output. In the agent's system prompt, a developer can instruct Claude to use FFmpeg to extract screenshots from the video at regular intervals. Claude then uses the extracted images to confirm the video's visual quality. This is one form of environment inspection, the practice of letting Claude observe the results of its actions, and it helps ensure that the final output meets expectations.